**Q: I'm a bit nervous about letting an agent loose on my files. Is there a way to make a Claude Agent SDK agent tell me what it intends to do and wait for my OK first?**

Plan mode does that: the agent comes up with a plan for you to approve before it takes any action. The Claude Cookbook's chief of staff example for the Python SDK enables it by passing `permission_mode="plan"` to `send_query()`, a helper function that the example defines in `chief_of_staff_agent/agent.py` to wrap its agent loop.

```python
from chief_of_staff_agent.agent import send_query

result, messages = await send_query(
    "/budget-impact hiring 3 senior engineers. Save your insights by updating the 'hiring_decision.md' file in /output_reports or creating a new file there",
    permission_mode="plan",
    output_style="executive",
)
```

The example ships with the `permission_mode="plan"` line commented out, so uncomment it when you want the planning step.